**The four principles for crafting a Claude prompt**

The Claude Help Center lists four principles for writing a prompt, meaning the message sent to Claude, that gets a helpful answer:

1. Explain the ask simply and clearly.
2. Include as much context as possible.
3. Break complex requests down into substeps.
4. Give Claude feedback.

The first three concern what goes into the prompt. The fourth covers what the user says after Claude replies, such as follow-up instructions, clarifications or a request to rewrite the answer.